**Forty versions, and which ones are new?**

A nonprofit's grant-writing plugin has a long history of updates. When an upload fails with a gateway error, the developer scrolls through every version trying to spot one that was not there before.

The Plugins API on Claude Platform gives you a marker for this. Before sending Create a version, read the plugin's `latest_version_id`, the ID of its latest version, and record it. If the upload returns a `5xx` or its response is lost, list the plugin's versions and look only at those newer than the recorded one. If you recorded none, look at those created since your first attempt.

A newer version still has to be yours: its `created_by` must be an `api_actor` with your key's `api_key_id`. When runs share the key or you do not know the ID, also compare its `release_notes` with what you uploaded.